# How the Meeting Request Extractor processes an email

The email agent demo in the `anthropics/claude-agent-sdk-demos` repository uses listeners. A listener is a TypeScript file that exports a `config` object and an async `handler` function, and the handler runs when the configured event occurs. The Meeting Request Extractor is an example listener at `agent/custom_scripts/listeners/meeting-extractor.ts`:

```typescript
export const config: ListenerConfig = {
  id: "meeting_extractor",
  name: "Meeting Request Extractor",
  description: "Extracts meeting details from emails and creates calendar events",
  enabled: true,
  event: "email_received"
};
```

Because the event is `email_received`, the handler sees every incoming email. Two gates decide whether it does anything with a message.

The first gate needs no model. The handler lowercases the subject and returns unless it contains "meeting", "schedule", "call" or "sync". A message without one of those words is never passed to `context.callAgent`, the demo's method for asking Claude for a structured answer.

The second gate uses Claude's answer, stored in `details`. A subject can contain "call" without proposing one, so the handler checks a boolean from the result:

```typescript
if (!details.isMeetingRequest) return;
```

An email that stops here produces no notification, no label and no star.

Messages that pass both gates trigger three actions in this order, where `meetingInfo` is the formatted summary text:

```typescript
await context.notify(meetingInfo, {
  priority: "high"
});

await context.addLabel(email.messageId, "meetings");
await context.starEmail(email.messageId);
```

The `description` field says that the listener creates calendar events, but the example handler contains no such step. It notifies the user, applies the `meetings` label and stars the email.